**Worked example: a payroll run under the small-business plugin's personal-data rules**

Suppose a business owner runs the `payroll-prep` skill from Anthropic's small-business plugin with Gusto connected. The plugin's shared file, `small-business/shared/personal-data.md` in anthropics/knowledge-work-plugins, decides what may reach the output.

1. **The payload arrives.** The file notes that Gusto and QuickBooks Payroll employee payloads carry dates of birth, SSN flags and home addresses. Claude is instructed to read such a field for the step that needs it and then drop it, with no copy in working notes, no echo to confirm, and nothing left in a rendered page.

2. **Personal details are left out.** Dates of birth and the home addresses of employees and contractors are never reproduced in any output. An employee's work location is fine to show.

3. **Pay figures go in.** Each person's rate, hours, gross, net and deductions may appear, because `payroll-prep` is one of the payroll and tax outputs the file permits. The others are `plan-payroll`, `tax-season-organizer` and the journal lines in `month-end-prep`. The same figures stay out of any brief, pulse, hiring output or customer-facing draft.

4. **Bank details are cut short.** Full account and routing numbers are never reproduced, whether they belong to the business or to anyone it pays. The bank name or the last four digits is as far as an output goes.

5. **The owner asks for an employee's date of birth anyway.** The file tells Claude to say that the plugin does not reproduce that field and to point to the source system, where it sits under its own access controls. The reply is one line, with no lecture.